**`AddSource("MyService")` next to the Anthropic C# SDK source**

`AddSource` subscribes an OpenTelemetry tracer provider to a source of spans by name. When your code wraps Anthropic C# SDK calls in spans from its own `ActivitySource`, that source's name needs its own entry, alongside `com.anthropic.sdk.csharp*`. For `new ActivitySource("MyService")`, the name to add is `"MyService"`.

```csharp
using var tracerProvider = Sdk.CreateTracerProviderBuilder()
    .AddSource("com.anthropic.sdk.csharp*")
    .AddSource("MyService")
    .AddConsoleExporter()
    .Build();
```